**Q: I'm using Claude through Amazon Bedrock and keep hearing I should "eval" my prompts. What does that process look like from start to finish?**

A prompt evaluation, or eval, is a repeatable way to score how well a prompt works. The Claude Academy course on Claude with Amazon Bedrock teaches a typical workflow of five steps:

1. Draft an initial prompt.
2. Create an evaluation dataset of sample inputs.
3. Feed the dataset through Claude and collect the responses.
4. Feed those responses through a grader, which scores their quality.
5. Change the prompt and repeat.

The last step makes the workflow a loop. Each revised prompt goes through the same pipeline, so you can compare its score with the scores of earlier versions.